Someone looking on GitHub for the official C# client of the Claude API should not guess the location from the NuGet package name, because the names differ. The package is simply called `Anthropic`, while the repository sits under the `anthropics` account with a longer name that includes the language. The Anthropic C# SDK's repository is `anthropic-sdk-csharp`, and its full URL is https://github.com/anthropics/anthropic-sdk-csharp.